**Beta Files types before TypeScript SDK 0.122.0**

`client.beta.files` in a TypeScript SDK release older than 0.122.0, or a Python SDK release older than 1.2.0, has types that match what the Files API returns under the `files-api-2025-04-14` beta header. A list response in that form is `{ data, has_more, first_id, last_id }`. Every Anthropic SDK with earlier releases behaves this way below its own cutoff version. Code that depends on those types should stay on such a release until it has migrated off them.